**Q: If I start something with Claude in Chrome, is the conversation stuck in the browser?**

It isn't. Anthropic's August 26, 2026 announcement of general availability describes a flow in which you give Claude a task in your browser, work across tabs, and then continue the conversation in the Claude desktop, mobile and web apps. A conversation that began as a browser task in Chrome can therefore be picked up later in any of those three apps. Continuing on a phone happens in the Claude mobile app, since at that date Claude in Chrome itself did not yet run on mobile.